**Teaching Claude a task of your own in Claude Desktop (Claude for Government)**

You can have Claude pick up your instructions for a task by itself whenever a request falls within them, which is what a skill does. Where your organization permits personal skills, Claude Desktop for Claude for Government lets you write a skill or upload an existing one by selecting Add under Skills. Keep in mind that a skill added this way is local: it remains on the computer where you added it.